**Is there an SDK helper that executes my custom tools in a Managed Agents session?**

*I've got a Claude Managed Agents session that calls custom tools, and I'm tired of wiring up the execution by hand. Which languages have something for this?*

Three of Anthropic's SDKs do: Python, TypeScript and Go. They include a session tool runner, which runs your tools when a session makes custom tool calls. Tool runner support for Managed Agents is in beta, covers all models, and is listed for the Claude API and Claude Platform on AWS.

That language list is shorter than the one for the general tool runner, which is also in the C#, Java, PHP and Ruby SDKs. Those four are not named as having a session tool runner.